**Exercise: what can Claude do after a running result?**

A coding agent uses async tools on the Claude Messages API with `claude-opus-5-6`. Its `tools` list holds `run_tests`, which takes 4 minutes, and the wait tool, `{ "type": "wait_20261101", "name": "wait" }`. Request 1 carried the user's task, and Claude called `run_tests`. Request 2 went out immediately with this block:

```json
{ "type": "tool_result", "tool_use_id": "toolu_01", "content": "Started job 12. The tests are still running.", "status": "running" }
```

For each response below, decide what the application should send next.

**A. Claude says that the tests are running and calls `wait`.**
*Answer:* Claude uses `wait` when it has nothing else to do or say until a result arrives, and the application is the one that answers it. Hold the answer until the tests finish. Then send request 3 with two blocks: a result for the `wait` call and a second result for `toolu_01` with the outcome. Claude reports which test failed, and the whole exchange has taken three requests.

**B. Claude calls a different tool.**
*Answer:* It has other work, so it doesn't wait. Run that tool and return its result as for any call. As soon as the tests are done, place their result in the next message that you send.

**C. Claude writes a message to the user and calls no tool.**
*Answer:* The turn has ended, but the work hasn't. This is a normal response. When the tests finish, start a new `user` message that contains the second result for `toolu_01`.